**Q: Am I right that the timeline part of a write-spec document is where splitting a big feature across releases gets proposed?**

Yes. Suggested phasing, for a feature that is too large for one release, is one of three things that the Timeline Considerations section covers. The `write-spec` skill in Anthropic's product-management plugin includes that section in the product requirements document (PRD) it has Claude produce. The other two things are hard deadlines and dependencies. For hard deadlines, the skill names contractual commitments, events and compliance dates as the kinds to record. For dependencies, it means reliance on other teams' work or releases. Phasing is conditional: it is suggested if the feature won't fit in a single release.